**`session_id` in the Python Agent SDK**

`session_id` is an option of `ClaudeAgentOptions` in the Claude Agent SDK for Python that makes a session use a specific ID instead of an auto-generated one. Its type is `str | None` and its default is `None`. The value must be a valid UUID. It can't be combined with `continue_conversation` or `resume` unless `fork_session` is also set.

```python
import uuid
from claude_agent_sdk import ClaudeAgentOptions

options = ClaudeAgentOptions(session_id=str(uuid.uuid4()))
```